The MCP Contributor Discord serves people working on the Model Context Protocol (MCP) and its projects, and it is not a support channel. Two kinds of request belong elsewhere. A reproducible bug is reported as an issue on the repository that the bug affects. A question about how to use MCP starts from the documentation.